An old library catalog program has no API, so a vendor's agent operates it through the screen. The vendor ships one build on the Claude API and another on Amazon Bedrock. After the move to Claude Fable 5.2, only the Claude API build returns 400 errors.

The cause is the earlier computer use tool. Claude Fable 5.2 rejects a `tools` entry of type `computer_20251124` on every platform except Amazon Bedrock. Its replacement is the `computer_toolset_20260801` toolset, sent without a `name`, display dimensions, or the beta header:

```json
{"type": "computer_toolset_20260801"}
```

The agent loop must also be updated for the toolset.

On Amazon Bedrock, Claude Fable 5.2 and Claude Mythos 5.2 still accept the earlier tool. With the InvokeModel API, the request body includes:

```json
{"anthropic_beta": ["computer-use-2025-11-24"]}
```